**quote-build when the pricing basis is weak**

`quote-build`, the quoting skill in Anthropic's Claude for Manufacturing plugin, lists edge cases where the basis for a price is thin. When a part is new and no comparable prior job exists, Claude says so and does not produce a confident number. When the quantity is far outside anything the plant has run, Claude flags the extrapolation explicitly. When a required rate was not supplied, Claude names the rate and the lines it blocks, never invents it, and gives no total and no unit price for the job by any other route.